**Worked example: where did each Connector come from?**

An administrator at a Claude Enterprise organization wants a table of the organization's Connectors, the remote MCP servers added for its members. The table should show who added each one and which directory listing it came from. The Claude API's Connectors API fits because it serves Claude Enterprise organizations. It is in beta, and it is unavailable to Claude Platform (Claude Console) organizations and to organizations with HIPAA readiness enabled.

With an Admin API key that has the `read:connectors` scope, the administrator runs the List Connectors call and pipes the result to `jq`:

```bash
curl https://api.anthropic.com/v1/organizations/connectors \
    -H 'anthropic-version: 2026-10-21' \
    -H 'anthropic-beta: ce-connectors-2026-09-16' \
    -H "Authorization: Bearer $ANTHROPIC_API_KEY" \
  | jq -r '.data[] | [.id, .created_by.type, .created_by.user_id, .directory_connector.name] | @tsv'
```

The filter starts at `data`, the array of connectors and one of two top-level fields in a `200` response.

For a connector that a member added, `created_by` has `type` set to `user_actor` and carries `user_id`, `name` and `email_address`. `updated_by` takes the same shape when a member last changed the connector's settings. The filter prints `user_id` because `name` and `email_address` are null once the person has left the organization or deleted their account. Connectors added by an Admin API key or an Anthropic process show `api_actor` or `system_actor` instead.

The last column comes from `directory_connector`, an object of type `directory_connector` with `id`, `name`, `description`, `url` and `directory_url`. It is null for a custom connector, so that column is empty for those rows.

The table covers one page. The other top-level field, `next_page`, holds the token to send as `page` to get the next page.